**The `Left` key in the `/btw` overlay of a Claude Code background session**

`Left` detaches you from an attached Claude Code background session when the `/btw` side question overlay is open, and it returns you to agent view. The side question keeps running while you are away. The next time you attach to that session, the overlay reopens showing either the question or its answer. Before Claude Code v2.1.257, `Left` didn't detach there.